# Worked Example: Tracing "show me analytics" Through an MCP App

An MCP App is an interactive HTML interface supplied by a Model Context Protocol (MCP) server and rendered in the chat. This trace has four participants: the user, the agent (the host side of the conversation, where the model runs its tool calls), the app in its iframe, and the MCP server.

1. The user writes "show me analytics", and the interactive app is rendered in the chat.
2. The agent sends `tools/call` to the server and gets the result back.
3. The agent pushes that tool result to the app.
4. The user interacts with the app.
5. The app sends its own `tools/call` request, addressed to the agent.
6. The agent forwards the call to the server, which answers with fresh data.
7. The agent passes the fresh data to the app, and the app updates its display.
8. The app can send a context update back to the agent.

Steps 5 to 7 show how isolation and tool access coexist. The app remains isolated from the host, yet it reaches MCP tools over the secure postMessage channel, with the agent relaying the call.

The messages between app and host use JSON-RPC and form their own dialect of MCP. `tools/call` in step 5 is among the messages shared with the core protocol. Others resemble core messages, as `ui/initialize` does, and most are new methods whose names start with `ui/`.

Over this connection the app can do four kinds of things: request tool calls (step 5), receive data from the host (steps 3 and 7), update the model's context (step 8) and send messages.